**Setting inheritance in Claude Tag is independent**

Inheritance in Claude Tag is worked out separately for each setting, not for the group of six. Storing one value on a Slack channel doesn't cut the channel off from its workspace's other values. For instance, a channel can set `enabled` to `true` inside a workspace where it is `false`, and still inherit that workspace's `model`. The Claude Tag API that manages these values is in beta and available only to Claude Enterprise organizations.